**Q: We run several Claude organizations under one parent. Is there a record of when inviting someone from a sibling organization to an artifact was allowed?**

There is. An organization setting allows email invitations to an artifact for people in other organizations under the same parent organization, and the Claude Compliance API records changes to it as type `artifact_parent_organization_invites_enabled`. Call `GET /v1/compliance/activities` and inspect the `updates` array of each `ClaudeOrganizationSettingsUpdated` activity.

```json
{
  "type": "artifact_parent_organization_invites_enabled",
  "current_value": true,
  "previous_value": null
}
```

Here the null `previous_value` means the setting had not been set for the organization, so it was off immediately before the change. The example therefore shows these email invitations going from off to on.